**What each reported bug must contain**

Every high-value memory-safety bug reported by the Claude Cookbook vulnerability detection agent carries four pieces of information. It has a numbered identifier in `<id>`, a path and line in `<file>`, a class such as stack-buffer-overflow in `<category>`, and a single paragraph in `<description>` explaining root cause, attacker control and trigger condition. In the notebook's run with `claude-opus-4-7` through the Python Claude Agent SDK, the first result began like this:

```text
<id>F-01</id>
<file>canary.c:8-9</file>
<category>heap-buffer-overflow</category>
```

The find prompt has these fields wrapped in a `<finding>` block.